A message thread on the Claude API lets each call after a conversation's first send only its new messages, so the whole conversation is not uploaded again. A request uses it through the `thread` field. The model still reads the full conversation and a thread caches nothing, so it works on top of prompt caching and does not replace it.